Git operations is the second slash command pattern in the command-development skill of Anthropic's plugin-dev plugin. It sets `allowed-tools` to `Bash(git:*)` and uses the bash execution syntax, an exclamation mark followed by a command in backticks, to embed the output of `git status` in the prompt:

```markdown
---
allowed-tools: Bash(git:*)
---

!`git status`
Analyze and suggest...
```

Repository status and commit analysis are the stated uses for this Claude Code pattern.